Setting the owner of a HubSpot CRM record means filling its `hubspot_owner_id` property, which takes the owner's `id` rather than the `userId`. A single owner can be fetched by either identifier, because `idProperty` defaults to `id` and can be set to `userId`. The list of users able to own records comes from a separate call with the parameters `email`, `limit`, `after` and `archived`. These two endpoints form the HubSpot Owners API, as documented in the `hubspot` plugin of Anthropic's `claude-tag-plugins` repository.

```
# one owner
GET /crm/v3/owners/{id}

# list owners
GET /crm/v3/owners
```